Convenience alone is not a reason to replace a Claude app's tools during an eval. There are two valid reasons: the tool would affect the real world (an email goes out, a database is written, a file is deleted), or it relies on live external state that is no longer what it was. Absent those, the eval runs the app's actual entry code and measures what really happens. Where one applies, the technique is tool stubbing.